**`stop_reason: "refusal"` in the MCP tutorial client**

`refusal` is the `stop_reason` value that the Anthropic Messages API returns when Claude declined to answer. The chatbot in the "Build an MCP client" tutorial (Model Context Protocol docs, 2026-07-28) reports the refusal to the user and takes the query back out of the conversation. Its TypeScript version does so by restoring the message array to `historyLength`, the length saved before the query was added:

```typescript
if (response.stop_reason === "refusal") {
  this.messages.length = historyLength;
  finalText.push("[The model declined to answer; the query is not kept in history]");
  break;
}
```